**`private_key_jwt` client for workload authorization grants**

`private_key_jwt` is the method for registering a client when an authorization server requires one for workload authorization grants from a self-hosted Claude Managed Agents deployment. The client is registered under the deployment's key set, with an ID other than the deployment's issuer URL. Its assertion has the authorization server's issuer URL as `aud`, and an `exp` 150 seconds after its `iat`. The server allows only the JWT bearer grant type for it and accepts each `jti` once.